**What the person brings to work with AI**

Critical thinking, sound judgment, creativity and ethical oversight have to come from a human, because AI can't supply them. A teacher who works with AI therefore keeps an essential role in the collaboration. This is a key takeaway of "AI capabilities and limitations," a lesson in Claude Academy's course AI Fluency for K-12 Educators: the uses of generative AI that work best are the ones that pair what humans do well with what AI does well.